An engineer named Lars wrote a short set of saved instructions to make Claude Code answer in his company's report format. He meant to add to Claude Code's usual engineering guidance, and wonders whether his file replaces it.

By default it does. A custom output style, the markdown file that changes Claude's role, tone, and output format, leaves out the software engineering instructions of the `claude_code` preset (the system prompt the CLI uses) and uses its own. To keep them and layer his text on top, Lars adds one frontmatter line:

```markdown
---
name: Report Format
description: Company report layout
keep-coding-instructions: true
---
```

Those engineering instructions exist only in Claude Code's full system prompt. In a session on the shorter system prompt, `keep-coding-instructions` has no effect. Setting `CLAUDE_CODE_SIMPLE_SYSTEM_PROMPT` to `0` selects the full prompt on any model.